**Q: Am I right that the LlamaIndex cookbooks for Claude include something on multi-modal apps? I think I saw one but can't remember the file name.**

That's correct, and the file is `Multi_Modal.ipynb`. It is the sixth and last notebook listed in the README of the `third_party/LlamaIndex` folder, titled "LlamaIndex <> Claude Cookbooks", in the anthropics/claude-cookbooks repository. The notebook helps developers build multi-modal applications using LlamaIndex, a data framework for LLM-based applications that benefit from context augmentation. Be careful not to confuse it with the similarly named `Multi_Document_Agents.ipynb` in that folder, which is about an efficient RAG pipeline for a large number of documents.